**I want everyone's Claude Desktop coding to happen on our shared dev VM rather than on laptops. What config does that?**

Combine three keys in Claude Code's managed settings on each user's computer. This applies to users signed in to Desktop with a Claude account:

```json
{
  "disableDesktopLocalSessions": true,
  "sshConfigs": [
    {
      "id": "shared-dev-vm",
      "name": "Shared Dev VM",
      "sshHost": "dev.example.com"
    }
  ],
  "sshHostAllowlist": ["dev.example.com"]
}
```

In this `managed-settings.json`, the first key turns off sessions on the user's own computer (Desktop v1.37937.0 or later). The `sshConfigs` entry gives everyone a saved SSH connection, and `sshHostAllowlist` limits Desktop's SSH sessions to that host. The Claude Code CLI, Cowork, and cloud sessions aren't covered by `disableDesktopLocalSessions`.